A translation bureau keeps its terminology skill in a private GitHub repository, separate from the project that defines its agents. Linguists pushed corrections yesterday, the developer reapplied, and the skill didn't change.

That is how pinning works. When an agent file references a skill by a URL of the form `https://github.com/<owner>/<repo>/tree/<branch>/<dir>`, `ant apply` (the `ant` CLI command that syncs Claude API resources with files) downloads that directory, uploads it, and pins it to the resolved commit. Later pushes to the branch aren't picked up by an ordinary run. To move past the pinned commit, the developer runs:

```bash
ant apply --upgrade
```

Since the repository is private, `GITHUB_TOKEN` must be set. The same URL form and pinning apply to a directory of Anthropic's open-source `anthropics/skills` repository.